**Agent tools in the Firecrawl plugin**

The Firecrawl plugin for Claude, listed in the Claude marketplace for searching and extracting web data, includes three agent tools. They are `firecrawl_agent`, `firecrawl_agent_status` and `firecrawl_agent_activity`. These three close the plugin's list of 13 tools on the marketplace page, where they appear in that order directly after `firecrawl_gov_search`.